# Worked example: renaming and recoloring a Workspace with curl

A platform team wants to give a Workspace a new name, a new color and two labels, using the Claude API from a shell. The call for this is Update Workspace, a `POST` to `/v1/organizations/workspaces/{workspace_id}`, with the Workspace's ID as the last path segment.

```bash
curl https://api.anthropic.com/v1/organizations/workspaces/$WORKSPACE_ID \
    -H 'Content-Type: application/json' \
    -H 'anthropic-version: 2026-10-21' \
    -H "Authorization: Bearer $ANTHROPIC_API_KEY" \
    -d '{
          "display_color": "#6C5BB9",
          "name": "Workspace Name",
          "tags": {"env": "prod", "team": "platform"}
        }'
```

The body sends only `display_color`, `name` and `tags`. That is a complete request, because every body parameter of Update Workspace is optional, including the three left out here: `data_residency`, `external_key_id` and `user_profile_id`. The `anthropic-version` header is optional as well, although this command sets it to `2026-10-21`.

Both strings meet their limits. "Workspace Name" falls within the 1 to 255 characters allowed for `name`. The value `#6C5BB9` is a hash sign followed by six hexadecimal digits, which satisfies `^#[0-9A-Fa-f]{6}$` and the 7-character maximum for `display_color`, the color that stands for the Workspace in the Anthropic Console.

On success, the response is a `Workspace` object. One failure calls for running the command a second time. If the API answers with HTTP 503 and `error.details.error_code` is `change_outcome_unknown`, part of the update may have been saved and part may not. Repeating the identical request completes it, and any change that was already saved is not applied twice.